**Deploying `disableRemotePreviewScripts` to a computer with no managed settings**

`disableRemotePreviewScripts` stops scripts in HTML files opened in the Claude desktop app's SSH and WSL sessions, and it can be set only in managed settings. If the computer running the desktop app receives no other Claude Code managed settings, the administrator also sets `parentSettingsBehavior` to `"merge"` in the managed settings being created:

```json
{
  "disableRemotePreviewScripts": true,
  "parentSettingsBehavior": "merge"
}
```

On Windows, creating a managed settings file has a side effect: users lose WSL sessions until the administrator allows them.